**`unanswered` in `AskUserQuestionOutput` annotations (TypeScript Agent SDK)**

`unanswered` is an optional key inside an `annotations` entry of `AskUserQuestionOutput`, the output of the `AskUserQuestion` tool in the TypeScript Agent SDK. The same entry can also hold `preview` and `notes`. When an app sets `unanswered`, it picks one of three values: `skipped` if the user skipped the question, `replied_in_chat` if they sent a chat message instead, or `dismissed` if they closed the question.

```typescript
type AskUserQuestionOutput = {
  // other fields omitted
  annotations?: Record<string, { preview?: string; notes?: string; unanswered?: "skipped" | "replied_in_chat" | "dismissed" }>;
};
```